**Motley AI: Questions and Answers on Its Parts**

**What does the plugin add to Claude?**
Motley AI, a plugin in the Claude marketplace, gives Claude a governed semantic layer over the business database that a user has connected. The term covers three things: shared metric definitions, dimensions and relationships between tables.

**What engine does it run on?**
The engine is SLayer. Motley describes SLayer as its open-source semantic engine and states that Motley is built on it.

**How many tools does the plugin provide?**
It provides 13.

**What are they called?**
In alphabetical order, the tool names are:

- `create_model`
- `delete`
- `edit_model`
- `get_identity`
- `inspect`
- `list_resources`
- `query`
- `report_feedback`
- `resolve_feedback`
- `save_memory`
- `search`
- `show_feedback`
- `show_session`

**Are there patterns in the names?**
Three names end in `_feedback`: `report_feedback`, `resolve_feedback` and `show_feedback`. Two end in `_model`: `create_model` and `edit_model`. Four are single words: `delete`, `inspect`, `query` and `search`. The remaining four are `get_identity`, `list_resources`, `save_memory` and `show_session`.

**Does having tools named `delete` and `edit_model` mean that Motley alters database contents?**
Motley's listing states that Motley does not change the data in an organization's databases. The listing also says that Motley's reading is confined to the data sources the organization connects.